A small shop's owner receives an email with no drawing, only the words *"a 4140 bracket, 2 x 1.25 x 0.75 in, one 0.500 in through-bore."* He still wants a model to estimate from.

The rfq-to-quote skill in the Claude for Manufacturing plugin handles this as Path A. It uses the same build as C2, the drawing-based path, with the text in place of the drawing. Every dimension and tolerance carries `reading_basis: from_text`, and its `source_ref` names the file and the line or paragraph it came from. Text almost never states datums, so any datum the build needs is marked `inferred` and shown at Gate 3, the estimator's review. The estimate is emitted with:

```
origin: built_from_text
drawing_revision_priced_to: null
```

The result is a ROM, a rough order of magnitude, and never a firm quote.